If any workspace on Claude Platform on AWS is still using a customer-managed encryption key (CMEK), a request to remove that key's registration is rejected. A registration is an entry in the organization's record of registered AWS KMS key ARNs, and removing one is authorized by the IAM action `DisableKey`. The key in AWS KMS is left as it was. The encryption key actions (`RegisterKey`, `GetKey`, `ListKeys`, `UpdateKey`, `DisableKey`) manage registrations only, without creating, altering, or disabling KMS keys.